**Worked example: which destinations receive a Claude API request's spans?**

An organization has the Default Workspace plus two others, `search` and `sandbox`. It sets up three OpenTelemetry destinations, each pointing the Claude API at an OTLP endpoint, and all three are enabled.

Destination A is created with the Anthropic Python SDK, using admin credentials:

```python
import anthropic

client = anthropic.Anthropic()

destination = client.organization.telemetry_destinations.create(
    endpoint_url="https://gateway.example.com/otlp",
    headers={"authorization": "Bearer YOUR_OBSERVABILITY_API_KEY"},
    traces={"content_mode": "metadata_only"},
    workspaces={"type": "all"},
)

print(destination.id)
```

The `workspaces` argument makes A cover all workspaces, and the printed `id` identifies it. An admin adds the other two in the Claude Console. Destination B uses **Selected** with `search` chosen. Destination C uses **All except** with `sandbox` chosen.

The routing rule is that spans go to every enabled destination covering the workspace in which the request or Managed Agents session runs. Applying it gives:

| Where the request or session runs | A (All) | B (Selected) | C (All except) |
| --- | --- | --- | --- |
| Default Workspace | Yes | No | Yes |
| `search` | Yes | Yes | Yes |
| `sandbox` | Yes | No | No |
| `billing`, created next month | Yes | No | Yes |

The first and last rows follow from the definition of **All**, which includes the Default Workspace and workspaces created later. **All except** inherits both and drops only what was selected. **Selected** covers nothing beyond its list, so `billing` reaches B only if someone adds it.

A single Messages API request in `search` therefore sends spans to three endpoints. After delivery, the service behind each endpoint holds the data outside Anthropic, under its own retention and access controls.